**Q: I'm new to this and about to zip up some skills for Claude Tag. How should the folders inside be arranged?**

The upload in organization settings expects a Claude Code plugin, which is a bundle of skills, and it accepts three layouts. The first has the manifest at the archive root and a folder for each skill:

```text
.claude-plugin/plugin.json
skills/<name>/SKILL.md
```

The second is that same structure wrapped inside a single top-level folder, so both `.claude-plugin/plugin.json` and `skills/` sit one level down.

The third is for a single skill only: a `SKILL.md` at the top level of the archive, with frontmatter that declares the plugin's components. In all three cases the file must be a `.zip` or `.plugin` archive no larger than 200 MB.